**The prompt caching add-on that isn't HIPAA eligible**

Comparing one Claude request's cache fingerprint with the next requires holding something between them. Anthropic holds cryptographic hashes and token-count estimates for a short time, without storing the prompt or the output. That fingerprint is the retained artifact behind a "Yes (qualified)" rating for zero data retention, Legacy or Enterprise Frontier Safeguards (beta). HIPAA readiness includes prompt caching in the Messages API but excludes this comparison feature, cache diagnostics, which is requested with `diagnostics` on `/v1/messages`.